**A slow sweep of streetlight controllers**

A city maintenance app asks Claude Opus 4.8 which of 60 streetlight controllers are faulty. Each controller answers quickly, yet the sweep drags, because the model takes a turn after every lookup.

Programmatic tool calling removes those turns. Claude writes code that calls the status tool from a code execution container, and the model is not re-sampled (asked to generate again) between the tool calls inside one code execution. That is where the latency benefit comes from. It requires the code execution tool at version `code_execution_20260120` or later.

Because the saving applies within one execution, batch similar operations into a single code execution when possible: one script covering all 60 controllers. Each call still counts individually toward rate limits. Strictly sequential work, where Claude must reason over each result before the next call, is a weak fit, since the script cannot skip that round trip.